**Handing over connector details after a tunnel deployment**

Once you have deployed the stack for a Claude Enterprise MCP tunnel, prepare three items for each MCP server: its connector URL, the authentication settings that should be selected, and any OAuth client ID. As the engineer, you pass these along. Creating the custom connector from them in claude.ai is a step for an Owner or Primary Owner of the organization.